**Decision Guide: Which PaidSync GA4 Skill Answers Your Question?**

The Google Analytics Skills by PaidSync.ai plugin has six skills for Google Analytics 4 (GA4): `ga4-key-events-check`, `ga4-paid-traffic-quality`, `ga4-property-audit`, `ga4-results-recap`, `ga4-tracking-fix` and `ga4-traffic-drop-diagnosis`. This guide matches four of them to the questions they address.

**"Do our key events count real results?"** Use `ga4-key-events-check`. It looks at which events are key events and whether each one fires. It also examines double counting, the counting method, and events that fire on page load.

**"Is some of our paid traffic wasted?"** Turn to `ga4-paid-traffic-quality`, which finds paid traffic that GA4 shows as wasted. It surfaces paid sessions with low engagement or no key events, by source, medium, campaign and landing page. Bot-like bursts and campaigns that GA4 cannot name are also within its scope.

**"Why did our numbers fall?"** Pick `ga4-traffic-drop-diagnosis` when sessions, users or key events have dropped. The skill works out whether the drop is real or the result of broken tracking, and it finds the exact day the drop started. It identifies which channels, devices, countries and landing pages carry the drop, and it considers consent and tag changes.

**"How did the period go?"** Choose `ga4-results-recap` for a plainly written summary of a week, month or quarter. Sessions, users, engaged sessions, key events and revenue are set against the period before and against last year, by channel, campaign and landing page.

The remaining two skills handle setup: `ga4-property-audit` covers the property audit, and `ga4-tracking-fix` covers tracking fixes.